**What the On-Call Kit agent may produce**

Humans carry out every mitigation in Anthropic's On-Call Kit, and the agent leaves the state of monitored systems untouched. What it may produce is a closed list. It can post channel messages, propose diffs as PRs, and write to `lessons.md`, `paging-log.md` and `eval/shadow-log.md`. It can send pages if a pager is bound, and update the weather report page if the team opted in to that status report. No allowlist exists to adjust. ONCALL.md spells out this contract so every reader of the policy knows it, under the name read-only guarantee.